# How to compact a Claude API conversation in the background (Python)

A long multi-turn conversation can outgrow the model's context window. Compaction on the Claude API writes a summary that takes the place of the earlier turns. Compaction on demand (beta `compact-2026-09-04`) returns that summary from a separate request, and when that request runs in the background, no turn waits for it.

**1. Write the summary request.** It carries the conversation's messages plus two extra fields. Here `shared` is a dict of the settings that every request in the conversation uses.

```python
COMPACT_BETA = "compact-2026-09-04"

def summarize(messages):
    return client.beta.messages.create(
        **shared,
        messages=messages,
        betas=[COMPACT_BETA],
        compaction={"type": "summarize"},
    )
```

**2. Start it once the prompt passes a size you choose.** Submit a copy of the history to a `ThreadPoolExecutor` (`pool`) and note how many messages the copy holds. `pending` begins as `None`.

```python
if not pending and prompt_tokens > 50_000:
    pending, held = pool.submit(summarize, list(history)), len(history)
```

**3. Swap the summary in before a later turn.** Confirm that the result is ready and that its `stop_reason` is `"compaction"`. Only the messages it covers are replaced, and the turns that happened in the meantime stay after it.

```python
if pending and pending.done():
    summary, pending = pending.result(), None
    if summary.stop_reason == "compaction":
        history[:held] = [{"role": "assistant", "content": summary.content}]
```

**4. Send the beta on ordinary turns too.** After the swap the history holds a summary, and regular requests then need `betas=["compact-2026-09-04"]`.

Pick the size in step 2 with room to spare. Turns sent while the summary is being written carry the full history, so ask early enough that they still fit in the context window.